Where can a team check which request options might fail before it points a data analysis service at `claude-sonnet-5-6`? The concern is usually something the old code sends by habit: a mandatory tool call (forced tool use), a pre-written start to the reply (prefill), or sampling parameters. Settings of this kind can come back as 400 errors. Anthropic collects them in the Claude Sonnet 5.6 migration guide at https://platform.claude.com/docs/en/models/sonnet-5-6/migration-guide#request-requirements, in the part titled "Request requirements".